An open-source maintainer uses a coding helper that keeps submitting patches without tests. She wants to tighten its instructions from a Python script, but only if no co-maintainer has changed the helper since she last loaded it.

Her helper is an agent on Claude Managed Agents (beta), a stored configuration with a version number. The Python SDK's `client.beta.agents.update` takes the agent's ID, the fields to change, and optionally the version she last read:

```python
updated_agent = client.beta.agents.update(
    agent.id,
    version=agent.version,
    system="You are a helpful coding agent. Always write tests.",
)

print(f"New version: {updated_agent.version}")
```

Because `version=agent.version` is present, the change lands only while the agent remains at that version, and otherwise the request returns a 409. After a successful call, `updated_agent.version` holds the new number. Dropping the `version=` argument would make the same update unconditional.